**Screenshot presence as a prompt caching variable**

Among the things that can invalidate cached messages on the Claude API are a new `tool_choice`, a changed `disable_parallel_tool_use` value, and a switch between images being present and absent. The last item is the one that screenshot-based tools run into. With browser use, screenshot presence affects the messages cache, exactly as it does with computer use. A browser use conversation that moves from text-only turns to turns containing a screenshot has toggled image presence. Cached tool definitions and the cached system prompt precede messages in the prefix and fall outside that invalidation.